**Compliance Access Key coverage across an organization tree**

If a Compliance Access Key, the credential used with the Claude Compliance API, covers the parent organization, its directory calls return data from every linked organization underneath that parent. The whole tree is therefore reachable with a single key. Coverage of the parent is the condition. The key's scopes still apply: `read:compliance_org_data` for most directory endpoints, and `read:compliance_user_data` for users, user preferences, and group members.